`agent.custom_tool_use` is the agent event that Claude Managed Agents (beta) emits when the agent calls one of your custom tools. It is paired with a user event, `user.custom_tool_result`, which is the response to that call. The pairing has a condition: your application sends `user.custom_tool_result` if the call is allowed.